**Token-saving tips for the Claude API all read like one big pile to me. Is there any structure to them?**

There are two groups, and both target tokens that never influence an agent's answer. Input trimming stops unneeded content before it enters a request: dynamic filtering in the web fetch tool, image resizing, tool search with deferred loading, and programmatic tool calling. Context lifecycle management removes history the agent no longer needs: context editing clears stale tool results, and automatic compaction keeps a long loop from carrying its whole history forward. Cutting such tokens rarely costs output quality. Savings are less certain, since not every lever saved money when Anthropic measured it, so test each one on your own workload.